**Q: A coworker told me Anthropic's `pdf` skill does all of its Python work with pypdf. True?**

That is mistaken. The `pdf` skill in the anthropics/skills GitHub repository divides Python PDF work among three libraries, each with its own role:

- **pypdf** handles basic operations: merging PDFs, splitting them, extracting metadata and rotating pages.
- **pdfplumber** handles text and table extraction.
- **reportlab** handles creating PDFs.

pypdf does appear in the skill's quick start, which opens a file, counts its pages and extracts text with it. But for pulling tables out of a document the skill's examples use pdfplumber, and for building a new document such as `hello.pdf` or `report.pdf` they use reportlab.